A Class 6 record is reported as an exception in the claude-for-manufacturing plugin's pulse day record under one condition only: the dataset marks it with `contradicted_by`. When that holds, its kind is `one_sided_contradicted`; otherwise it stays out. The pulse day record is the daily history row that `morning-plant-pulse` stores for each site, and the plugin sits in Anthropic's claude-plugins-official repository. Every reported item gives a reference (`ref`), a `kind` and a `commitment_impact`, and the required list holding these objects is named `exceptions`. A day with none still carries the field:

```yaml
exceptions: []
```